A developer building a classroom quiz kiosk is writing a startup call that loads the curriculum prompt before students sit down. The call includes a user message, and the developer is unsure what to write. A blank space seems tidy, while a carefully worded "please do not reply" seems safer.

For a prompt cache pre-warm on the Claude API, a request with `max_tokens: 0`, the placeholder user message can be any non-whitespace string. A lone space does not qualify, and special wording is unnecessary. The placeholder is read during prefill, the step that processes the prompt and writes the cache, but it is never answered. One word is enough:

```json
"messages": [{"role": "user", "content": "warmup"}]
```

The response returns `content: []`. The `cache_control` marker stays on the curriculum system prompt, which real kiosk requests share, and off the placeholder.